If a customer asks why the company's system prompt is absent from the records in their Amazon S3 or Google Cloud Storage bucket, the answer is that Claude Platform leaves it out. The same goes for three other pieces of the company's requests, namely its output schemas, its tool definitions and its MCP server definitions. The records affected are the customer's Transcripts under Enterprise Frontier Safeguards.